Sofia wrote a policy saying that database migrations need two sign-offs. The next day a migration merged with one, even though the check on the pull request showed that someone still had to approve. She suspects the tool is broken.

The tool is Claude Approvals, the Claude Ship check (public beta, Team and Enterprise plans) that compares GitHub pull requests with a policy file and reports who still has to approve. Reporting and blocking are separate. The check blocks a merge only where it has been made a required check in GitHub, and it normally doesn't block in observe mode, the mode where it reports what the policy would decide.

Sofia has two things to confirm: that **Claude Approvals** is set as a required check in GitHub for that repository, and that her policy is enforced rather than in observe mode.